**Q: MCP Enterprise-Managed Authorization: who decides whether an employee gets access?**

The organization's identity provider (IdP) does. The Enterprise-Managed Authorization extension for the Model Context Protocol (MCP) makes the IdP the authoritative decision-maker. It determines which MCP servers employees can reach and the conditions under which they can reach them, and it grants or denies access according to organizational policy.

This differs from a standard MCP deployment, where the individual user authorizes an MCP client for each MCP server. Under the extension, an employee signs in with their corporate identity, and whether they can then use a given MCP server depends on what the organization's policy allows, as evaluated by the IdP.